**The `bundle_id` path parameter in Update Bundle Plugins**

`bundle_id` is the path parameter of Update Bundle Plugins, the beta Claude API method that replaces the Plugins held by a Claude Tag Bundle. It is a string that carries the Bundle's identifier, and that identifier starts with `capp_`, as in `capp_011CZkZjLP1cWxj5EtMmdgbq`. The value fills the placeholder in the request path:

```
POST /v1/organizations/claude_tag/bundles/{bundle_id}/plugins
```